**Four retrieval patterns in one MongoDB engine**

An agent on Claude Managed Agents answers only as well as its retrieval grounds it. The MongoDB Atlas recipe in the Claude Cookbook (June 22, 2026) packages four retrieval patterns as Python functions called builders. A builder returns a list of MongoDB aggregation stages, which pymongo then executes with `coll.aggregate(...)`.

| Pattern | Builder | MongoDB stage |
|---|---|---|
| Vector search | `build_vector_pipeline` | `$vectorSearch` |
| Full-text search | `build_lexical_pipeline` | `$search` |
| Hybrid by reciprocal rank fusion | `build_rank_fusion_pipeline` | `$rankFusion` (MongoDB 8.0+) |
| Graph traversal | `build_graph_pipeline` | `$graphLookup` |

Because each result is a plain list of stages, a single pattern can be lifted into another collection and placed behind another agent's tools. The recipe's own fraud-review agent calls exactly these functions through its custom tools.

Three of the builders (vector, full-text and hybrid) finish with a shared projection that shapes the output:

```python
def _project_stage(with_score: bool = False) -> dict:
    proj: dict[str, Any] = {f: 1 for f in PROJECT_FIELDS}
    proj["_id"] = 0
    if with_score:
        proj["score"] = {"$meta": "score"}
    return {"$project": proj}
```

The stage keeps the fields configured in `PROJECT_FIELDS` and drops `_id`. Only the hybrid builder passes `with_score=True`, so only its results carry a `score` field taken from `{"$meta": "score"}`.

Trying the patterns needs little setup on the embedding side. The seed fixture in `example_data/mongodb_on_cma/` already contains precomputed embeddings, which means that loading the sample transactions and building the indexes works without an embedding provider key.